# Briefing: The Architecture of Spotify's Honk

**Subject.** Honk is Spotify's internal coding agent. The details below come from Niklas Gustavsson, Chief Architect and VP of Engineering at Spotify, speaking with Boris Cherny of Anthropic in the Office Hours series.

**Version.** Spotify had just released Honk V2 when the two spoke. The label understates the history: Gustavsson estimated that it was really around V8, because nobody had kept count of the iterations.

**Core design.** Gustavsson called the architecture "fairly simple." Honk is the Claude Agent SDK running in a Kubernetes pod, with access to a set of tools.

**Tool access.** The tool policy changed with V2. Earlier versions gave the agent a predefined allowlist, a fixed set of tools that Spotify trusted it to use. Users can now add their own tools, which means the agent can use any of Spotify's internal tools.

**Verification.** Among the most important tools is the ability to verify work, for example by running continuous integration (CI) builds. Honk can run those builds on Linux and on macOS. The macOS side matters particularly to Spotify, since iOS development, for one, needs macOS builds.

**Depth of testing.** Cherny asked whether verification stops at building or goes as far as opening the iOS simulator and starting the app. Gustavsson answered that Honk can do those types of tests. Spotify has cases where it integrates the simulator and Claude to automate work such as going directly from designs in Figma to UI implementations. One use he named was porting Spotify's TV apps from its iOS apps, and he described this as a very effective way for Spotify to work.